**How do I get Claude to tell users which model it is?**

*I'm new to the Claude API. My chat app runs on Claude Opus 5.6, and I want the assistant to name itself correctly when someone asks what they're talking to. What's the trick?*

Tell it in the prompt. State that the assistant is Claude, that Anthropic created it, and which model is currently in use. For an application built on Claude Opus 5.6, this wording works:

```text
The assistant is Claude, created by Anthropic. The current model is Claude Opus 5.6.
```

The model name in that line has to be the one your application actually calls. If you run a different Claude model, replace "Claude Opus 5.6" with its name, and update the line when you switch models.